**Q: Does Anthropic have a beginner session on Claude Cowork, and do I need to install or prepare anything first?**

Yes. Anthropic offers an on-demand webinar called "Claude Cowork in an Hour: Where do I start?" It lasts one hour and runs a few Claude Cowork tasks from start to finish, so viewers see each piece of work carried through to the end. Nothing needs to be prepared, because Anthropic lists the requirements as "No prerequisites. No setup." The webinar's description says that by the end of the hour, viewers will know how to run their first real task and where to go next.